**Q: I assumed Pass@k in Anthropic's contextual retrieval cookbook is a plain hit or miss per query. Is that how the code counts it?**

Not quite, because a query can earn partial credit. The Python evaluation in the Claude Cookbook guide "Enhancing RAG with contextual retrieval" (September 13, 2024) scores each query as the number of golden chunks (the expected correct chunks) found in the top k results, divided by that query's number of golden chunks. A match is strict: the retrieved chunk's stripped `original_content` must exactly equal the stripped golden content.

```python
retrieved_content = doc["chunk"]["original_content"].strip()
if retrieved_content == golden_content:
    chunks_found += 1
    break
```

```python
query_score = chunks_found / len(golden_contents)
total_score += query_score

average_score = total_score / total_queries
pass_at_n = average_score * 100
```

Pass@k is therefore the sum of the query scores, divided by the total number of queries, times 100.